An inventory forecasting chatbot for bakeries is getting a smoke test, and its author needs expected values to compare against. The session has three turns on `claude-opus-5-6` with adaptive thinking, the beta header `thinking-binding-controls-2026-08-01`, and `prefix_mismatch_behavior` set to `"drop_block"`. A `system` prompt is added on the third request alone.

The Claude API reports dropped thinking in `input_transformations`. The first two responses have no entries. The late prompt changes the content before both earlier thinking blocks, so the third response lists them:

```text
thinking blocks: 1, entries: 0
thinking blocks: 1, entries: 0
thinking blocks: 1, entries: 2
thinking_dropped messages.1.content.0 prefix_binding_mismatch
thinking_dropped messages.3.content.0 prefix_binding_mismatch
```

The counts might be lower, since `claude-opus-5-6` can skip thinking on a turn. With `"error"` in place of `"drop_block"`, the third request gets the 400 error saying that the block is bound to a different conversation.